**Q: How does an MCP client tell if an auth server supports `offline_access`?**

Read the Authorization Server Metadata and look for `offline_access` in its `scopes_supported` field. SEP-2207, a Final Model Context Protocol (MCP) proposal created on 2026-02-04, names this check as the way to detect servers that follow the convention of letting clients explicitly request refresh tokens through that scope. The client can then adapt: if it wants a refresh token and the value is present, it MAY add `offline_access` to the scopes it got from the resource server before making authorization requests. Look at the Authorization Server's metadata and not the MCP server's Protected Resource Metadata, which SHOULD NOT list `offline_access`. Receiving a token is still not guaranteed, and the current MCP specification is authoritative over this historical SEP.